**`OAuth token does not meet scope requirement` in Claude Code**

```text
OAuth token does not meet scope requirement: user:profile
```

This Claude Code authentication error reports that the stored login token was issued before a permission scope existed that a newer feature needs. In the message shown, the scope is `user:profile`. Run `/login` to receive a new token that carries the current scopes. You can do this while still signed in, because logging out first isn't required.